**Session-produced files and their lifetime**

Session-produced files in Claude Managed Agents (beta) are the files that the session itself created. They are scoped to that session, so deleting the session permanently deletes them along with its filesystem. Anything worth keeping must be downloaded before the delete. There is also a timing detail: an output file written at the end of the last turn can take a few seconds after the session goes `idle` to appear in the session's file list. Confirm that every expected file is listed, download it, and delete the session last.